**A routine dependency update crashes a Node service**

A meeting-room booking service traces its Claude calls with the Anthropic TypeScript SDK and `@opentelemetry/sdk-trace-node`. After a fresh install pulls in newer packages, it fails at startup with "Named export 'SeverityNumber' not found". The team wants it running again without rewriting the tracing setup.

The failing import is `@opentelemetry/exporter-trace-otlp-http`, the OTLP exporter that sends OpenTelemetry spans to an observability platform. From version 0.300.0, it needs a newer `@opentelemetry/api` than `@opentelemetry/sdk-trace-node` allows.

Because this team is keeping `@opentelemetry/sdk-trace-node`, the answer is an exporter from before 0.300:

```bash
npm install @opentelemetry/exporter-trace-otlp-http@"<0.300"
```

Using the latest exporter is also possible, but it means replacing `@opentelemetry/sdk-trace-node` with a different set of OpenTelemetry packages.